**Q: Two asks from my VP: was Common Room first on these eight deals, and how much of our total pipeline did it source? Can the roi-attribution skill handle both?**

The Common Room roi-attribution skill handles them through different routes, with different limits.

The eight deals fit Path B, which checks whether Common Room was first on up to 10 named opportunities. Path B is contact-level, covers workflow actions only, and needs action logs enabled.

The total-pipeline question is Path C, for "how much of all our pipeline or won did Common Room source". That route gives only outcomes plus an activity trend, and the result is labelled as correlation.